Late on a Friday, an engineer upgrading a construction firm's scheduling integration runs the release check and sees two `Verified` lines. Two out of three looks close enough, and she considers going ahead.

She should stop. An MCP tunnel release in Claude Enterprise has three signed artifacts: the Helm chart, the `tunnel-gateway` image, and the `tunnel-client` image. The cosign verification script prints one `Verified` line for each artifact whose signature and provenance both pass. With fewer than three lines, the release must not be deployed, and the next task is finding out why verification failed.

With three lines, she deploys by the digests that were verified. If the firm uses a private registry, she copies the release to it. The check needs cosign 3 or later, with digests taken from the MCP tunnel releases page.